**My team lives in Notion, and my partner prefers Canva. Can grow-pipeline deliver there, and what if those aren't hooked up?**

Both are supported through your stored output preference. The grow-pipeline skill in Anthropic's small-business plugin delivers the same content in the form you chose. With docx or md, you get a DOCX or markdown file. With notion, Claude creates a Notion page via the connector, at a named destination and never overwriting. With canva, it creates a Canva Doc via the Canva connector as a new design each run, named with the date, with tables turned into lists. If Notion or Canva is not connected, the skill falls back to the visual artifact (an HTML page) and tells you that is why.